**Three things a server can present to HashiCorp Vault**

A self-hosted Claude Managed Agents server can log in to HashiCorp Vault with a role ID and a secret ID from a file, with its pod's service account token, or with a token that Vault Agent has written to disk. These correspond to the settings `approle`, `kubernetes` and `token_file`, and you set only one. The `kubernetes` option doesn't work with the server Helm chart. Your choice sits beside `address` and `prefix` in a `secret_store` block of `type: hashicorp_vault`:

```yaml
secret_store:
  type: hashicorp_vault
  address: https://vault.internal:8200
  prefix: cma-server/prod/
  token_file: /run/vault/token
```